**Comparison: prompt, tool call and file frames in operation**

Inference hooks (Claude Enterprise only) send an organization's AI security server up to three kinds of frame, each needing an allow or deny verdict. The kinds differ in timing and share one failure mechanism.

| | Prompt | Tool call | File |
| --- | --- | --- | --- |
| What waits for the verdict | The governed request | A response that produces a tool call frame, with **Validate tool calls** on | Each checked upload, with file checks on |
| Timeout setting | Verdict timeout | Same as prompts | **File verdict timeout (ms)** |
| Range | 1 to 10,000ms | 1 to 10,000ms | 1 to 10,000ms |
| Default | 5,000ms | 5,000ms | 10,000ms |

**What the clock measures.** For prompts and tool calls, the administrator's timeout spans the whole exchange, from connection and TLS handshake through request and response. The file timeout includes the time spent sending the frame, which means a large frame over a slow link can run out of time.

**What users feel.** With enforcement on, every governed request in the organization gets slower by the server's round trip. Tool call and file verdicts are waited for in shadow mode as well, so shadow mode doesn't remove those delays. Keep verdicts quick, and load-test the server ahead of a rollout to a large organization.

**What they have in common.** A single circuit breaker serves all three kinds. It stops enforcement after sustained webhook failures, such as timeouts, and a failure on any kind of frame counts toward it. Separate timeouts therefore don't isolate the frames from each other: a run of failed file frames can end the checks on prompts and tool calls too. The test prompt that **Test connection** sends is excluded from the count.